`distinct_session_count` replaces `distinct_conversation_count` on `/v1/organizations/analytics/projects`, the Claude Enterprise Analytics API endpoint for the new projects experience. Its `project_id` values start with `chan_` instead of `claude_proj_`. Query parameters are the same as on the classic project usage endpoint, `/v1/organizations/analytics/apps/chat/projects`, with one restriction: the `project_id` filter takes `chan_` IDs only.